Omar is on call for an internet provider's help assistant. One specialist, which the main agent calls as a tool, came back with nothing at all, and another time it returned a loose paragraph instead of structured fields. He needs a rule for both cases.

Step 4 of the skill in Anthropic's single-agent-loop-kit repository says to check the result in code. The wrapper tool validates the subagent's reply against the schema, `templates/subagent_response.schema.json`, before handing it to the main agent: every field present, the right types, no extras.

An empty reply is an error. A reply that does not fit the schema but says something is passed on marked low confidence, with a caveat that it was not checked. The tool must not pass a malformed or empty result along as if it were an answer.